Letting an agent run routine queries but not bulk exports, or read low-sensitivity data while sensitive records demand step-up authentication, calls for decisions that take context into account. Anthropic's Zero Trust for AI Agents guide describes a method that weighs factors including the current risk score, source location, time of day, requested action, resource sensitivity and agent identity before access is granted, with no need to create a new role for each access pattern. That method is attribute-based access control (ABAC).